The value `2026-10-21` appears as a header in the example request for Get Workspace Member, the beta Claude API endpoint that fetches a single member of a Workspace. A caller may include this header or leave it off, because the endpoint marks it as optional. Its value is a string, and its name is `anthropic-version`, so the complete line reads `anthropic-version: 2026-10-21`.